Claude Tag is an ambient, multiplayer presence in Slack. Each channel has one Claude, and everyone in that channel shares it. Wherever Claude Tag is switched on, mentioning it guarantees a reply. A mention is not a requirement, though: Claude Tag can also reply to a message in which nobody tagged it.